**Why does `./bin` in my extra Compose file no longer resolve?**

*I wrote an additional Compose file for self-hosted Claude Managed Agents 0.14.0. It refers to `./bin` and extends the `cma-onprem` service. Dropped next to the new release's Compose files, it doesn't work. What moved?*

The directory layout and the service name both changed for upgrades from 0.15.0 or earlier. The new release keeps its Compose files one level down, in `compose`, so relative paths in your own Compose files go up a level: `./bin` becomes `../bin`. The server's service is now `cma-server`, so replace `cma-onprem` as the service name in your file. Container paths under `/etc/cma-onprem/` and `/run/cma-onprem/` also change, to `/etc/cma-server/` and `/run/cma-server/`.